**Decision guide: does the Zoom Video SDK command channel fit the message?**

The command channel lets participants in a Zoom Video SDK session exchange custom data. The questions below draw on the Windows "Command Channel" example in the Zoom plugin of Anthropic's knowledge-work-plugins repository.

*What kind of data is it?* The example lists application-specific signaling, game state synchronization, custom control messages and real-time collaboration data as the channel's use cases.

*How often is it sent?* The rate ceiling is 60 messages per second.

*How large is each message?* About 1KB is the recommended maximum size.

*Must every message arrive?* Delivery is best effort and is not guaranteed.

*Do latecomers need the history?* They won't get it from the channel. Commands are not persisted, so anyone who joins late misses the commands sent before then.

*Is a plain string format enough?* The example's sample delegate manages with one. It broadcasts a greeting to all participants when `onSessionJoin()` fires, replies to `ping` with a `pong` addressed only to the sender, and recognizes prefixed commands. Here `m_cmdHandler` is the example's `CommandHandler` helper object.

```cpp
void onSessionJoin() override {
    // Send hello to all participants
    m_cmdHandler->SendToAll(L"hello");
}
```

For the prefixed form, it tests `cmd.find(L"action:") == 0` and then reads the action with `cmd.substr(7)`, which drops the seven characters of the prefix. Since nothing is persisted, a participant who joins after that greeting was sent does not receive it.